# Decision record: retiring our retry middleware

**Context.** Our service uses client-side fallback, where SDK middleware handles a refused request. We want the Claude API to do the retry through server-side fallback, which is in beta.

**Availability.** The beta is offered on the Claude API and on Claude Models on Google Cloud (Anthropic managed). Supported models are `claude-fable-5-2`, `claude-mythos-5-2`, `claude-fable-5-1`, `claude-mythos-5-1`, `claude-fable-5`, `claude-opus-5-6`, `claude-opus-5-5`, `claude-opus-5`, `claude-sonnet-5-6`, and `claude-sonnet-5-5`. We run `claude-opus-5-6` on the Claude API, so we qualify.

**Decision.** Interactive calls go to `beta/messages/create` with the header `server-side-fallback-2026-07-01` and a `fallbacks` value, which may be `"default"` or a list of named models. Both parts are needed, since the header alone never causes a retry. The only event that causes one is a safety classifier's refusal.

**Consequences.**

1. These calls need a client without middleware. The SDK raises an error if `fallbacks` is combined with client-side fallback.
2. The nightly batch job omits the field, because batch processing doesn't accept it.
3. The size estimator omits it too. Token counting rejects `fallbacks`, so we count once per model ID.
4. The header string is pinned in configuration. Only `server-side-fallback-2026-07-01` and `server-side-fallback-2026-06-01` work with `fallbacks`; every other `server-side-fallback` beta gives a 400 error.
5. Our fallback credit handling stays, on a separate path. Both betas double as fallback credit betas, so refusals carry the token fields and may return a token. A request that sends a credit token can't also send `fallbacks`.